Field technicians photograph utility poles with a phone app whose resizing must run on the device, in a language other than Python. The developer ports this helper, which computes the size the Claude API resizes an image to:

```python
import math

def resized_size(width, height, max_edge, max_tokens):
    def fits(w, h):
        return (math.ceil(w / 28) * 28 <= max_edge and math.ceil(h / 28) * 28 <= max_edge
                and math.ceil(w / 28) * math.ceil(h / 28) <= max_tokens)
    if fits(width, height):
        return width, height
    if height > width:
        h, w = resized_size(height, width, max_edge, max_tokens)
        return w, h
    aspect = width / height
    lo, hi = 1, width  # lo always fits; hi never fits
    while lo + 1 < hi:
        mid = (lo + hi) // 2
        if fits(mid, max(round(mid / aspect), 1)):
            lo = mid
        else:
            hi = mid
    return lo, max(round(lo / aspect), 1)
```

Tall pole shots that exceed the limits take the recursive branch, which swaps width and height. Other oversized images get a binary search for the widest width that fits. Both `round()` calls must send exact halves to the even neighbor (818.5 becomes 818), as Python and the API do. Limits are 2576 and 4784 for Claude 4.7 and later, otherwise 1568 and 1568.